A 60-day period matters once a licensee has ceased all violation of the GPL: if a copyright holder gives no notice of the violation by reasonable means prior to 60 days after the cessation, that holder's license is reinstated permanently. Ceasing also reinstates it provisionally, unless and until the holder explicitly and finally terminates it. The rights were lost because propagating or modifying a covered work other than as expressly provided is void and ends them automatically, patent licenses under the third paragraph of section 11 included. These rules are section 8, "Termination", of the GNU General Public License v3.0, reproduced in anthropics/skills for FFmpeg 7.0.2.